Five tools give Claude access to Cafeteria's research on young consumers. Their names are `top_entities`, `mention_count`, `query_cafeteria_tables`, `custom_table_offer` and `request_custom_table`. Between them a team can find what is most mentioned, analyze named brands or topics, run read-only ClickHouse SQL, and see an offer for a custom research table, with the request sent only if the user asks. All five ship with the Cafeteria connector listed in the Claude marketplace.